**Q: How do I avoid the process startup delay when my first prompt goes out? TypeScript Agent SDK.**

Start the process ahead of time with `startup()`. It returns a `WarmQuery`, a handle to a subprocess that is already spawned and initialized. Calling `query(prompt)` on that handle writes the prompt directly to the ready process, with no startup latency, and returns a `Query`.

```typescript
interface WarmQuery extends AsyncDisposable {
  query(prompt: string | AsyncIterable<SDKUserMessage>): Query;
  close(): void;
}
```

The prompt is either a `string` or an `AsyncIterable<SDKUserMessage>`. With `warm` holding the handle from `startup()`:

```typescript
for await (const message of warm.query("Hello")) {
  console.log(message);
}
```

Each handle is single-use: `query()` can be called only once per `WarmQuery`.